**I typed a long bug report in Claude Code's `/feedback` dialog and it came back with "Couldn't send feedback (request timed out)". Please tell me I don't have to retype all of that.**

You don't. The dialog holds on to your text, so just send the report again. That advice covers `(request timed out)` and `(couldn't reach the service)` when either one comes straight after `Couldn't send feedback`.

Do resend, because the first attempt should be counted as not received. If other Claude Code requests are failing at the same time, check your network connection. Should the send keep failing, file the report at github.com/anthropics/claude-code/issues, leaving out confidential material because those issues are public.